**So, funny story: my trip-planning bot on Claude Fable 5.1 compacted its history, then lost a flight date and forgot it had promised a hotel shortlist. We write the summaries ourselves. Which instructions cover that?**

Items four through six of the recommended six-item prompt for client-side compaction address both losses:

```text
(4) exactly where things stand now — what has been covered, settled, or completed so far; (5) anything still open, unresolved, promised, or expected to happen next; (6) specific details that would be hard to reconstruct — names, numbers, dates, exact wording, links or references — kept exactly.
```

The hotel shortlist falls under item five as a promise still outstanding. The flight date falls under item six, which has Claude Fable 5.1 carry such details over unchanged. Item four records what is already settled, so the next context window knows which parts of the trip are finished.